**Declaring how widely an MCP discovery response may be cached**

HTTP separates `Cache-Control: public` from `Cache-Control: private`, and the Model Context Protocol (MCP) draws an analogous line in version 2026-07-28. When a server answers `server/discover`, it states the intended scope of any cached copy by choosing one of two strings, `"public"` or `"private"`. The server writes its choice into the `DiscoverResult` field named `cacheScope`, as in `"cacheScope": "public"`.